*So I got Claude enabled in our newly approved support channel on Slack, which was easier than expected! Can I sort out tool access whenever people start asking for it?*

Do it now instead. In Claude Tag, access comes in Bundles, each of which is a named set of access. For Claude's first session in the channel to have its tools, attach every Bundle that the channel needs right after you set up the channel with `enabled` set to `true`.

If you script approvals with the Claude Tag API (beta, Claude Enterprise organizations only), put the two steps back to back: set up the channel, then attach its Bundles.